**The call's ID is nowhere in my payload**

*I'm on call and didn't write this service. The Claude Messages API returns ``unexpected `tool_use_id` found in `tool_result` blocks`` for a late result from an async tool. I searched `messages` and no `tool_use` block has that `id`. What could be going on?*

Three causes fit:

- **The `tool_use_id` is wrong.** Correct it.
- **A message thread contains the call.** In the continue request's first message, move the late result ahead of any text.
- **The messages that contained the call are gone.** Trimming history does this, as does dropping the messages before a `compaction` block. Restore the call and its results from your own copy, or drop every result of that call if you have none.

Claude doesn't receive output you drop, so return anything it needs from a later tool call.